Three files and one optional subfolder make up a client matter on disk in claude-for-legal's corporate-legal plugin. Who the client and counterparty are, the matter type, key facts and overrides go in `matter.md`. Events, decisions, drafts and reviews are logged by date in `history.md`. Free-form working notes live in `notes.md`, and skill outputs can go in `outputs/`. The `matter-workspace` skill places them together in a `<slug>/` folder, named for the matter, inside:

```
~/.claude/plugins/config/claude-for-legal/corporate-legal/matters/
```